No packages have to be installed to audit a Claude API integration for edits that break preserved thinking, the check that ties each `thinking` block to the system prompt, tools and messages before it on models like Claude Haiku 5.5. The migration workflow supplies a pair of dependency-free Python 3 tools that never print credentials and ask for them only when the probe runs in a live mode. Use the project folder as the working directory so that relative capture paths resolve. The pair is `drop_block_probe.py` and `prefix_diff.py`, found under `shared/preserved-thinking-migration/`.